**Recipe: capture the final cost when a Claude Managed Agents session hits its spend cap**

A session with a `budget` pauses when it reaches that cap and emits `session.status_idle` with `stop_reason.type` set to `budget_reached`. A `session.usage` event with the final cost comes directly before that idle, so remembering the latest usage event is enough.

This TypeScript loop passes every event to your own `handle()` first, exits on `session.status_terminated`, keeps going on `requires_action` (the agent is waiting on the client), and exits on every other idle reason:

```ts
let lastUsage
let reason
for await (const event of stream) {
  handle(event)
  if (event.type === 'session.usage') lastUsage = event
  if (event.type === 'session.status_terminated') break
  if (event.type === 'session.status_idle') {
    if (event.stop_reason.type === 'requires_action') continue
    reason = event.stop_reason.type // end_turn, retries_exhausted, or budget_reached
    break
  }
}
if (reason === 'budget_reached') console.log(lastUsage)
```

With the cost in hand, choose a path.

*Continue the work.* Change the session's `budget`, usually upward, or remove it. Sending events will not help: the session is paused, not terminated, yet no event resumes it.

*Stop there.* Treat the session as done. If the user also asked to archive or delete it, confirm two things before calling `sessions.archive()` or `sessions.delete()`. First, `sessions.retrieve()` must report a `status` other than `running`. Second, no workflow run may be open, since an open run can produce a 400 even when the session is `idle`, and an archive that goes through ends the run.

On a self-hosted sandbox, add a check to the `continue` branch: `requires_action` with nothing pending to answer means the worker failed its claimed work item.